Archiving a single tunnel on the Claude platform is done with `POST /v1/tunnels/{tunnel_id}/archive`, which the Tunnels API calls Archive Tunnel. Looking up that same tunnel uses the shorter path without the `/archive` suffix, `GET /v1/tunnels/{tunnel_id}`, which is called Get Tunnel. In each path, `{tunnel_id}` stands for the tunnel's identifier. The Tunnels API needs the header `anthropic-beta: mcp-tunnels-2026-06-22`, and as a research preview it can change with no deprecation period.